**Seeing how much room is left**

A team running a customer-review summarizer keeps its Claude API rate limits in a hand-edited config file and estimates usage with its own counters. When an HTTP 429 arrives, nobody can say which limit was involved or whether the config file is still accurate.

The Claude API reports this information in two families of response headers. The `anthropic-ratelimit-*-limit` headers show the caller's limits. The `anthropic-ratelimit-*-remaining` headers show the remaining quota. The asterisk is a wildcard, so logging by prefix captures both families:

```python
# headers holds the HTTP headers of the 429 response
for name, value in headers.items():
    if name.lower().startswith("anthropic-ratelimit-"):
        print(name, value)
```

Comparing each `-remaining` value with its `-limit` value shows which quota has run low. The separate `retry-after` header gives the seconds to wait before the next attempt.